**Recording which instruction files Claude Code loads**

To keep an audit log of instruction files entering Claude's context, track them for compliance, or simply observe when they load, attach a Claude Code hook to the `InstructionsLoaded` event. Don't expect that hook to enforce anything. Blocking or modifying instruction loading isn't possible from this event, and returning JSON output won't help: Claude Code discards fields like `continue` and `systemMessage` when they come from an `InstructionsLoaded` hook. Its value lies in the record it keeps as `CLAUDE.md` and rules files load.